**Repository access without the GitHub token in the sandbox**

Claude Code can work on a GitHub repository in an environment that does not hold your GitHub token. A dedicated proxy retains the token outside and hands the sandbox scoped credentials instead, while another proxy limits network traffic to a default allowlist. File edits and shell commands happen in an isolated VM run by Anthropic. This is the default design of Claude Code cloud sessions, available with a Claude subscription; it does not describe sessions routed to an organization's self-hosted environment.